Content that a Claude API application expects to retrieve only once after storing it is cheaper to keep for five minutes than for an hour. The shorter storage is charged at 1.25x base input and comes out ahead with a single retrieval. The longer storage is charged at 2x base input and needs two retrievals before it saves anything. These break-even points belong to the two durations of prompt caching, the 5-minute cache and the 1-hour cache, and each retrieval is a cache read priced at a model-specific rate.